A developer working with memory in Claude Managed Agents for Amazon Bedrock deals with three resources: the store itself, the individual memories that it holds, and memory versions. Requests for any of the three begin with the same prefix:

```
/anthropic/v1/memory_stores
```

The beta interface that groups these store, memory and version endpoints together is the Memory Stores API for Amazon Bedrock.